**Do I have to loop over our child organizations one at a time to list remote Cowork sessions through the Compliance API?**

Looping isn't needed. With no organization filter, `GET /v1/compliance/apps/sessions/remote` already spans every child organization that the key may read, so a plain call enumerates remote sessions (Cowork sessions in Anthropic-managed cloud environments) across all of them.

When you want only some organizations, pass their identifiers in `organization_ids[]`, which accepts up to 500 values:

```
GET /v1/compliance/apps/sessions/remote?organization_ids[]=<org_a>&organization_ids[]=<org_b>
```

Omit the parameter to go back to the full set. Each returned session carries `organization_uuid`, which tells you the organization it belongs to.